Anthropic's post "New connectors in Claude for everyday life," dated April 23, 2026, announced that the Claude apps could connect to more than work tools. A connector links Claude to an outside service so that Claude can access it on the user's behalf. The expansion added apps that people use throughout the week, with AllTrails, Instacart, Audible, Tripadvisor and Intuit TurboTax among those named at the top of the announcement.